An administrator may want users of Claude Desktop on 3P with Microsoft Foundry to sign in through their default browser without typing a verification code. In that experience, the Microsoft sign-in page opens in the browser, the user authenticates with Entra ID and approves access, and a confirmation page appears, after which the user returns to Claude Desktop. This is the browser flow, and it is chosen with the value `browser` for the key `inferenceFoundryAuthFlow`.